On-demand compaction (Claude API beta `compact-2026-09-04`) summarizes a conversation when your code asks, and the request can be sent after any completed turn. To choose the moment, estimate the next request's size by adding `input_tokens` and `output_tokens` from the last response's `usage`, then compare the total with a limit you pick below the model's context window. With prompt caching, add the cache token fields as well. Sending the same messages to the token counting endpoint is another way to get the number. In Python, without caching:

```python
conversation_tokens = response.usage.input_tokens + response.usage.output_tokens
should_compact = conversation_tokens > COMPACT_AT_TOKENS
```